The review instructions in `REVIEW.md` of anthropics/anthropic-sdk-go, the repository of the Anthropic SDK for Go, treat three kinds of SDK code as Important findings. The first is a client-side copy of validation that the API does. The second is code that validates, reorders, defaults or drops part of a request the caller built. The third is code that fails on an enum member, union variant or field that this version of the SDK does not know.